**Q: Incognito means nothing leaves my laptop, correct?**

That's not what it means in Claude Desktop on third-party platforms (3P). An incognito chat stays out of your history and search and doesn't use memory, but its content still travels. Your organization's inference provider gets what any chat sends, and a connector gets the calls that Claude makes to it during the conversation.

The destination that's left out is telemetry: the organization's OpenTelemetry collector gets nothing about incognito chats. Administrators shouldn't expect to see these conversations there. Incognito chats require Claude Desktop 20.10192.0 or later with `incognitoChatsEnabled` set to `true`, and the key is off by default.